Agents in Claude Code plugins have broader tool access than commands, according to the tool-usage reference in the plugin-dev toolkit's mcp-integration skill. They can use MCP (Model Context Protocol) tools autonomously with no pre-allowed list, and, in the reference's words, "Can use any tool Claude determines is necessary." The reference adds one expectation: an agent should document which tools it typically uses. Its example agent, `asana-status-updater`, states:

```markdown
## Available Tools

The agent has access to all Asana MCP tools without pre-approval.
```